Amara, a data analyst, notices that Claude formats reports her team's way in the analytics channel on Slack but not when she asks in the finance channel or a direct message. She wants to know what it actually reads.

In a channel, Claude Tag reads:

- the custom instructions of the channel's scope chain, concatenated from **Slack** to the workspace to the channel
- the instructions of each bundle that applies there, a bundle being a set of access such as credentials, repositories and plugins
- the `CLAUDE.md` of any repository it clones

Claude doesn't read a channel's instructions in another channel or in a DM, which explains what Amara sees. If the finance channel is in the same workspace, a Claude Tag admin or Owner could put the format in **Workspace instructions** so that both channels get it.